**My agent makes several tool calls in a row. Does Claude only reason once at the very start, or can it reconsider as results come in?**

It can reconsider along the way. Thinking is the reasoning Claude does before it answers, and when tools are involved, Claude can also think after each tool result. Claude Platform calls this interleaved thinking.

Reasoning therefore isn't confined to a single pass ahead of the first tool call. If your agent runs three tools in sequence, Claude has the chance to think after the first result, again after the second, and again after the third. Tool results are among the material Claude works from, along with your prompt and its training, and agent work is one of the kinds of task that gain most from thinking.